**Should the question go inside the document block?**

*Python SDK, Messages API. I have a short policy text and a question about it, and I want citations. How do I lay out the user message?*

Use two blocks in the user message's content list: a `document` block for the policy and a `text` block for the question.

```python
client = anthropic.Anthropic()

response = client.messages.create(
    model="claude-opus-5-6",
    max_tokens=1024,
    messages=[{
        "role": "user",
        "content": [
            {
                "type": "document",
                "source": {
                    "type": "text",
                    "media_type": "text/plain",
                    "data": "Returns are accepted for 30 days. Shipping is free.",
                },
                "title": "Store Policy",
                "context": "Published on the store website.",
                "citations": {"enabled": True},
            },
            {"type": "text", "text": "How long do I have to return an item?"},
        ],
    }],
)
print(response)
```

The citable text goes in `data` under `source`. `title`, `context` and `citations` sit beside `source`. The optional `title` and `context` reach the model but are not cited.